**Q: NVIDIA OpenShell: what is it, what license, where do I get it?**

A: NVIDIA OpenShell is open source secure runtime software from NVIDIA, designed to control what an AI agent can execute and reach while it works. As Anthropic described it on September 28, 2026, it governs and monitors all AI agent behavior and enforces policies for every action. The license is Apache 2.0. It is available in two places: GitHub and NVIDIA's developer resources page. Anthropic presents OpenShell as a layer that customers can use with Claude Managed Agents, Anthropic's suite of APIs for building and deploying agents.